**Signs of a missing message loop**

The Windows message loop guide in the Zoom plugin for Claude lists four symptoms that point to a Zoom Windows SDK app with no message loop, the code that retrieves and dispatches Windows messages. Callbacks never fire. Timeouts occur after 10 to 30 seconds. The SDK produces no error messages. Debug output shows "waiting..." but nothing happens. The guide offers these among its debugging tips.